**Code review: a Claude Messages API loop that splits its tool results**

The loop under review handles turns in which Claude requests two tools at once, each through a `tool_use` block. After running them, it appends one user message per result, which leaves this history:

```json
[
  {"role": "assistant", "content": [tool_use_1, tool_use_2]},
  {"role": "user", "content": [tool_result_1]},
  {"role": "user", "content": [tool_result_2]}
]
```

**Blocking comment.** This shape is wrong and reduces parallel tool use. Of all the reasons Claude fails to make expected parallel calls, misformatted results in the conversation history are the most frequent, because Claude picks up the pattern and avoids batching. Collect the results and send them once:

```json
[
  {"role": "assistant", "content": [tool_use_1, tool_use_2]},
  {"role": "user", "content": [tool_result_1, tool_result_2]}
]
```

**Author's question: does this hold if we adopt async tools?** Async tools are an optional feature for slow custom tools. With them, the single-message rule covers the first `tool_result` block of each call. A call that is still running delivers its later blocks in later messages, so those follow-up messages are not a violation. The first blocks must still travel together.

**Non-blocking suggestion.** The change hand-writes the whole agentic loop, meaning the cycle of receiving tool calls, running them and returning results. The SDK offers a tool runner abstraction that takes care of that loop automatically, along with error wrapping and type safety. Consider it before adding more custom loop code.